Two teammates at a hackathon, one on a Mac and one on a Windows laptop, have downloaded a voice assistant example and need to get its Python packages installed before they can run anything.

The ElevenLabs <> Claude cookbook in the claude-cookbooks repository has them create a virtual environment, a project-specific Python setup, inside the cookbook's directory. The only command that differs between their machines is the one that activates it:

```bash
cd /path/to/claude-cookbooks/third_party/ElevenLabs
python -m venv venv

source venv/bin/activate  # On macOS/Linux
# OR
venv\Scripts\activate     # On Windows
```

The Mac user runs the `source` line, which also applies on Linux, and the Windows user runs the `Scripts` line. Dependencies are then installed with the venv activated:

```bash
pip install -r requirements.txt
```